**Q: Pairing Claude Sonnet 5.5 with Sonnet 4.6 through the advisor tool. 400. Why?**

Sonnet 4.6 is one of five models that the advisor tool can't name when Claude Sonnet 5.5 is the executor, meaning the main model of the request. The Claude API returns a 400 if the advisor tool's `model` is any of these:

- Claude Opus 4.8
- Claude Opus 4.7
- Claude Opus 4.6
- Claude Sonnet 5
- Sonnet 4.6

Resending won't change the outcome, because a 400 `invalid_request_error` is not retryable. The advisor tool's `model` value has to change, or the executor does.